Valuing a SaaS company in a spreadsheet with your own DCF procedure is a two-step job on the Claude API. Step one uploads the procedure as a custom Agent Skill. Step two is a single `client.messages.create` call in the Python SDK that turns on code execution and names both that Skill and Anthropic's Excel Skill, `xlsx`, under `container`.

```python
from anthropic.lib import files_from_dir

client = anthropic.Anthropic()

dcf_skill_id = client.skills.create(files=files_from_dir("/path/to/dcf_skill")).id

response = client.messages.create(
    model="claude-opus-5-6",
    max_tokens=4096,
    container={
        "skills": [
            {"type": "anthropic", "skill_id": "xlsx", "version": "latest"},
            {"type": "custom", "skill_id": dcf_skill_id, "version": "latest"},
        ]
    },
    messages=[
        {"role": "user", "content": "Build a DCF valuation model for a SaaS company"}
    ],
    tools=[{"type": "code_execution_20250825", "name": "code_execution"}],
)
print(response)
```